Sofia is planning a unit-conversion tool for Claude, and her design notes already include a table for remembering each caller between requests. Every conversion depends only on its own inputs, so she suspects the table is wasted work.

An MCP server, the program that offers tools to Claude, can run with no sessions. The one in Anthropic's quickstart "Build your first MCP server for Claude" uses Streamable HTTP, where each POST to `/mcp` is one MCP request, and it is stateless. In the MCP TypeScript SDK, used here from JavaScript, the choice is made on the transport:

```js
import { StreamableHTTPServerTransport } from '@modelcontextprotocol/sdk/server/streamableHttp.js';

const transport = new StreamableHTTPServerTransport({ sessionIdGenerator: undefined });
```

Passing `undefined` for `sessionIdGenerator` means no sessions. Keeping nothing between requests is the simplest shape for a server, and it is enough for tools like the quickstart's `roll_dice`, which only rolls dice and returns the total.